The close-month skill in Anthropic's small-business plugin closes the books and then refreshes the 30/60/90-day cash forecast. When the close has surfaced something that moves the forecast, the skill tells Claude to call out the delta, meaning the difference, against last month's forecast. Its two examples of such findings are a duplicate vendor charge removed and a settlement finally matched.